**The Harvest plugin for Claude**

Harvest is a plugin listed in the Claude marketplace. Its purpose is to let a person track time and review projects, budgets and invoices in Harvest without leaving Claude. The plugin works with a person's Harvest account, and the capabilities it describes involve both reviewing existing records and acting on them.

On the review side, the plugin lets the user look over the time entries, projects, tasks and invoices that their Harvest account already has access to. The records available through Claude are the ones that the account could reach in the first place.

The plugin also supports day-to-day work with time and billing. A user can start a timer and stop it, log time or correct time that has been logged, check a project budget or a time report, and list invoices or draft them from tracked work.

One rule governs both reviewing and acting. The Harvest plugin acts as the signed-in person, and it only sees or changes what that person's Harvest role and permissions allow. Two consequences are spelled out in the plugin's listing. First, a member cannot read another member's time. Second, a member cannot read a money figure that their role hides. The scope of what Claude can show or edit through the plugin therefore depends on the role and permissions of whoever is signed in to Harvest.